# Pre-release checklist for Java classes passed to `outputConfig` in Claude structured outputs

Run through these checks before shipping a class that the Claude Java SDK turns into a JSON schema for structured outputs. The `outputConfig(Class<T>)` method performs *local validation*, a schema check that sends no request. The API performs *remote validation* when the request arrives.

```java
import io.swagger.v3.oas.annotations.media.ArraySchema;
import io.swagger.v3.oas.annotations.media.Schema;

static class Concert {
    @ArraySchema(minItems = 1)
    public List<String> performers;

    @Schema(format = "date")
    public String eventDate;
}
```

1. **Confirm that every class yields a property.** A validation error occurs when a class has no fields or getters, when `@JsonIgnore` covers all its `public` members, when none of its non-`public` members carry `@JsonProperty`, or when a field is a `Map`, whose schema has an empty `"properties"` field.
2. **Search for `@JsonProperty(required = false)`.** The `false` has no effect. A schema derived from a class lists every property as required.
3. **Review type-specific constraints.** These come from the Swagger Core (OpenAPI 3) annotations `@Schema` and `@ArraySchema`. In `Concert`, they ask for at least one performer and a date-formatted string.
4. **Send a real request after changing a constraint value.** Local validation catches unsupported constraint keywords but never inspects their values. An unsupported value for `"format"` can get through locally and then produce an error from the API.
5. **Look for competing annotations.** When a Jackson annotation and a Swagger annotation both set one schema field, the schema gets the Jackson value.